The error code `slack_channel_set_up_settings_conflict` has no single fixed message. The Claude Tag API, a beta for Claude Enterprise organizations only, returns this `409` channel setup error with one of three texts, in which "place" means a channel or workspace:

- `the settings changed while this request ran; read them again and retry`
- `the place was removed while this request ran; read it again and retry`
- `the channel changed while this request ran`